**When Claude Code reached general availability**

General availability for Claude Code arrived on May 22, 2025, after a series of releases numbered 0.2.x. The Sonnet 4 and Opus 4 models were introduced on that date as part of the same update. The version that carried both announcements was 1.0.0, so a question about when Claude Code became generally available and a question about when it introduced Sonnet 4 and Opus 4 have the same answer.